Tomasz handles IT for a small fabrication shop. Nothing is hooked up to Claude yet, and he wonders if defect reports must wait until it is.

They don't. The `ncr-writeup` skill in Anthropic's Claude for Manufacturing plugin, which writes nonconformance reports, requires no connector. It runs on pasted findings, inspection exports and uploaded drawings.

Otherwise, it reads three places. The consolidated dataset, the `data-consolidate` workbook, supplies work orders, lots and on-hand inventory; its `inventory` tab has one row per part per location. The ERP, Oracle NetSuite or Infor M3, supplies shipments, which the workbook never carries. Microsoft 365 supplies drawings, specs and the quality document library. Tomasz can let inspectors start with pasted notes now, knowing that shipment records will come from the ERP once it is connected.